**Replace IP Allowlist with curl**

The Claude API's beta Replace IP Allowlist endpoint takes a JSON body with `ip_ranges`, the full list of ranges, and `ip_ranges_version`, the version from the read that the change is based on. The `anthropic-beta` header is required and the `anthropic-version` header is optional.

```bash
curl https://api.anthropic.com/v1/organizations/ip_allowlist \
    -H 'Content-Type: application/json' \
    -H 'anthropic-version: 2026-10-21' \
    -H 'anthropic-beta: admin-ip-allowlist-2026-10-22' \
    -H "Authorization: Bearer $ANTHROPIC_API_KEY" \
    -d '{
          "ip_ranges": [
            "192.0.2.0/24",
            "2001:db8::/48"
          ],
          "ip_ranges_version": "<version from the read>"
        }'
```